# Briefing: Rate-Limit Group Types in the Anthropic Terraform Provider

**Subject.** The Anthropic Terraform provider, in public beta, includes the `anthropic_rate_limits` data source. Each entry that it returns applies to a rate-limit group, and the groups come in six types.

**Where the types appear.** The same six names show up in two places. On the input side, they are the available values of the optional `group_type` string argument, which filters entries by group type: "batch", "files", "model_group", "skills", "token_count" and "web_search". On the output side, the read-only `items.group` attribute has one nested attribute per type.

| Nested attribute | What the group covers |
|---|---|
| `batch` | The Message Batches API |
| `files` | The Files API |
| `model_group` | A family of models |
| `skills` | The Skills API |
| `token_count` | The Token Count API |
| `web_search` | The Messages API web search tool |

**What each one contains.** All six nested attributes have an `id` string. Five of them have nothing else. The exception is `model_group`, which adds `display_name`, a human-readable name for the model group such as `Claude Sonnet 4.x`. That name is for display only and may change.

**Example.** This configuration asks only for entries that belong to model groups and outputs their display names:

```hcl
data "anthropic_rate_limits" "model_groups" {
  group_type = "model_group"
}

output "group_names" {
  value = [
    for item in data.anthropic_rate_limits.model_groups.items :
    item.group.model_group.display_name
  ]
}
```